A cloud architect at a logistics company skipped AWS's re:Invent conference, and her manager now wants a two-line summary of anything new for teams that use Claude on AWS. She can report two items. At re:Invent, Anthropic announced Claude Managed Agents for Amazon Bedrock and Claude via AWS AI Factories, both presented as new ways to build with Claude on AWS.

Each one widens a different choice. The first concerns how customers build agents: teams can build and run agents that work for hours at a time, with AWS operating the service and processing the data. The second concerns where customers deploy Claude: it brings Claude models into a customer's own data center, on infrastructure that AWS deploys and operates. To get started with either, Anthropic directs customers to their AWS or Anthropic account team.